**Confirming that a leaked credential was cancelled**

After a contractor accidentally pastes her Claude Security API credential into a group chat, her team lead asks her to cancel it and wants to see evidence afterwards. The Compliance API activity feed at `GET /v1/compliance/activities` is the place to check. When a user revokes one of their own personal access tokens for the Claude Security API, the feed can hold a `claude_security_access_token_revoked` activity.

The lead filters with `activity_types[]=claude_security_access_token_revoked` and looks for the matching `token_id`, a tagged ID shaped like "sctk_...". One caveat affects how he reads an empty result: some revocations are not recorded, for example those made outside Claude Security. A matching record confirms the revocation, but a missing one does not prove that the token is still active.